`bodyTimeout`, set on an `Agent` from undici version 7, raises the 5-minute limit that `fetch` has on Node.js. That limit is independent of `streamIdleTimeout`, the Anthropic TypeScript SDK's own limit on how long a started stream may go without data. Allowing 15 minutes requires both settings, with the agent passed as the `dispatcher` in `fetchOptions`:

```typescript
import { Agent } from "undici"; // version 7

const client = new Anthropic({
  streamIdleTimeout: 15 * 60 * 1000,
  fetchOptions: { dispatcher: new Agent({ bodyTimeout: 15 * 60 * 1000 }) }
});
```